**Self-test: creating the workspace for Enterprise Frontier Safeguards customers**

Try each exercise before reading its answer. All of them concern a company approved to offer Enterprise Frontier Safeguards (EFS) on Claude Platform.

**1. In the Claude Console, which selections does the new workspace need?**
Follow **Create workspace** at https://platform.claude.com/settings/workspaces, then select **Enterprise Frontier Safeguards**, your bucket for each of the two storage settings, and your customer-managed key if you use one. Companies whose customers all hold their own key and bucket skip this step.

**2. The page asks about your end users. How do you answer?**
Use the test for promptable and non-promptable offerings. After a **No**, pick a user profile for your whole application, or let setup create one, which passes your answer to Anthropic.

**3. A Go script sets `SafeguardsStorage` and `TranscriptsStorage` to different buckets. What is the risk?**
Safety Cases and Transcripts, the readable copies of prompts and responses, might not arrive. The Admin API fields `safeguards_storage` and `transcripts_storage` (`safeguardsStorage` and `transcriptsStorage` in Java and PHP; C# matches Go) should name the same bucket. With a key, add `external_key_id`: `ExternalKeyID` in Go and C#, `externalKeyId` in Java, `externalKeyID` in PHP.

**4. Name the two cases that call for the Console over the Admin API.**
One is needing approval of a user profile for your whole application, which the Console can request. The other is a `baa_confirmation_required` response.

**5. May protected health information (PHI) enter this workspace if it belongs to a customer?**
No. EFS isn't HIPAA-eligible, and your Business Associate Agreement (BAA) doesn't cover it, so PHI stays out, including PHI sent for customers.